**`disableAllHooks` in managed settings**

When `disableAllHooks` is `true` in Claude Code's managed settings (the settings an organization deploys), Claude Code disables every configured hook, and that includes the managed hooks themselves. One category continues: hooks that the Agent SDK registers in process keep running. That exception for Agent SDK hooks requires Claude Code v2.1.242 or later.

```json
{
  "disableAllHooks": true
}
```